The financial-statements skill in Anthropic's finance plugin (GitHub repository anthropics/knowledge-work-plugins) instructs Claude to run variance calculations on every income statement line item. Dollar variance is the current period minus the prior period, or the current period minus budget. Percentage variance follows this formula:

```
(Current - Prior) / |Prior| x 100
```

The denominator is the absolute value of the prior period figure. Margins and ratios get their own unit: the skill expresses their change in basis points (bp), where 1 bp = 0.01%.